**Counting tokens with beta types in Go**

Token counting goes through POST /v1/messages/count_tokens. When a Go program works in the beta namespace of Anthropic's Go SDK, it describes the request with `anthropic.BetaMessageCountTokensParams` and gets the count back as `*anthropic.BetaMessageTokensCount`, alongside an error. The non-beta `client.Messages.CountTokens` uses the same path with unprefixed types, while the beta version is `client.Beta.Messages.CountTokens`.

```go
client.Beta.Messages.CountTokens(ctx context.Context, params anthropic.BetaMessageCountTokensParams) (*anthropic.BetaMessageTokensCount, error)
```